# Worked example: getting auto mode checks for three subagents on Amazon Bedrock

Priya uses Claude Code on Amazon Bedrock in auto mode, where Claude Code by default asks Bedrock to check Claude's actions before they run. She wants her three subagents checked too.

| Subagent | Model | Checked? |
|---|---|---|
| Test runner | Sonnet 4.5 | No |
| File searcher | Haiku 4.5 | Only on Claude Code v2.1.341 or later |
| Planner | Opus 4.5 | Only on Claude Code v2.1.341 or later |

**The searcher and planner.** Her installed version is older than v2.1.341, so she updates. Both subagents keep their models.

**The test runner.** Claude Code doesn't request checks for subagents on Sonnet 4.5, Opus 4.1 or anything older. Priya has to set this subagent's `model` field to the full ID of a newer model, and she picks Sonnet 5.

**A wrong ID.** She types an ID from memory, and the request fails with `400 The provided model identifier is invalid`. The message means that Amazon Bedrock doesn't recognize the model ID in her region, and the ID it rejected is printed in parentheses after `API Error`. She looks up the IDs that her region offers:

```bash
aws bedrock list-inference-profiles --region us-east-1
```

The command requires the `bedrock:ListInferenceProfiles` permission, which her role has. She copies a Sonnet 5 ID from the list into the subagent's `model` field, because that is where she set the model. Had the bad ID come from her pinned model variables, she would have replaced it there.